The `Anthropic` import from `@anthropic-ai/sdk` brings the Claude TypeScript SDK's own types along with the client. `Anthropic.MessageParam`, `Anthropic.Message` and `Anthropic.Tool` are three of them, and others exist. These types are intended for every Claude API data structure in a TypeScript project, so equivalent interfaces should not be redefined by hand.

```typescript
import Anthropic from "@anthropic-ai/sdk";

const messages: Anthropic.MessageParam[] = [
  { role: "user", content: "Name a river in Portugal." },
];
```